Reusing the existing setup looks like the shortest path for a developer at a medical device maker. He is building an internal supplier-email sorter on Claude Platform and wants Anthropic's safeguards program for it. The company holds a Business Associate Agreement (BAA) with Anthropic and also has Legacy Zero Data Retention (ZDR). He plans to simply declare that the current organization handles no health data.

That declaration is exactly what to avoid. A company with both a BAA and Legacy ZDR uses Enterprise Frontier Safeguards (EFS, in beta) in a new organization. It does not confirm that its current organization is free of protected health information (PHI), whether in the Verification Portal, Anthropic's site for applying to programs, or through its account team. The sorter belongs in the new organization.